Human-written, human-verified and a model's outputs are the three possible origins of ground truth, the expected answers in an eval for a Claude application. Ask which one applies and record it as a tag. For the third origin, the tag also names the model that produced the outputs. That origin changes the meaning of scores: under reference-match scoring, which compares a response with the expected output, credit goes to imitating that model and not to being right.